The `submit-solution` skill in anthropics/cwc-workshops opens a StockPilot workshop attendee's pull request with the GitHub command below.

```bash
gh pr create --title "Workshop solution — <name>" --body-file -
```

The skill supplies a template for the PR body in two parts. "My decomposition" records the subagent approach, the final eval score, the tools dropped and the skills enabled. "Workshop feedback" records the hardest part, one thing the attendee would change, and anything else, which is free text left blank if there is nothing to add.